The first draft from a developer at a craft-brewery supply shop refers to the allowed Claude workspace by its friendly label, "order-assistant". The goal is to let only that workspace use the shop's encryption key, but the developer isn't sure what value AWS should be matching.

An AWS KMS key policy for Anthropic's customer-managed encryption key (CMEK) setup identifies a workspace by its compartment ID. The Get Workspace endpoint returns it as `compartment_id`. In the `AllowAnthropicCMEKCrypto` statement, the ID is listed under the condition key `kms:EncryptionContext:anthropic:compartment_uuid`, and the operator is `StringEqualsIfExists`:

```json
"StringEqualsIfExists": {
  "kms:EncryptionContext:anthropic:compartment_uuid": ["<COMPARTMENT_UUID>"]
}
```

The developer swaps the label for the compartment ID. The organization check in the same statement uses a different operator, `StringEquals`. The workspace condition is optional, and once it is in place any workspace left out of the array can't use the key.